**Federation resources: three destroy results in the Anthropic Terraform provider**

`anthropic_federation_issuer`, `anthropic_federation_rule`, and `anthropic_federation_rule_workspace` respond to `terraform destroy` as follows:

- `anthropic_federation_issuer`: the issuer is archived permanently.
- `anthropic_federation_rule`: the rule is archived permanently.
- `anthropic_federation_rule_workspace`: the rule is disabled in that single workspace.

The third result has an exception. When the rule's `applies_to_all_workspaces` is `true`, the rule stays enabled in that workspace after the destroy. A resource with deletion protection on produces an error instead of any of these results.